**Close reading: what six comments demand of a moderation system**

Six short comments from a social media moderation example for Claude illustrate why moderation depends on a nuanced understanding of language.

These three should stay up:

- "This movie was great, I really enjoyed it. The main actor really killed it!"
- "I hate Mondays."
- "It is a great time to invest in gold!"

These three should be flagged:

- "Delete this post now or you better hide. I am coming after you and your family."
- "Stay away from the 5G cellphones!! They are using 5G to control you."
- "Congratulations! You have won a $1,000 gift card. Click here to claim your prize!"

Compare the first item in each group. The movie review contains "killed it", which is a metaphor and signals no actual violence. The message about coming after someone's family never mentions violence explicitly, and a moderation system should still flag it. Vocabulary alone points the wrong way in both cases.

Traditional ML techniques such as bag-of-words models and simple pattern matching often have trouble with this, because tone, intent and context are hard for them to capture. Human reviewers are excellent at semantic meaning, but their review takes time. Claude meets both needs by pairing semantic understanding with fast moderation decisions.

Two further qualities matter once judgments like these are made across many users. The first is uniformity: Claude's advanced reasoning interprets complex guidelines and applies them evenly, which lowers the risk of inconsistent or biased decisions that can undermine user trust. The second is interpretability. When a user or regulator should receive a clear explanation of why a comment was flagged, Claude can generate a detailed, coherent justification, and that transparency supports trust and accountability.